"CodeWords knows me" and "a workflow therapist" are phrases that users of Agemo's automation platform CodeWords used, by the anecdotal account of co-founder Aymeric Zhuo, the second describing what the conversations felt like talking to. Fellow co-founder Osman Ramadan traced the product's stickiness to a model that knows how to empathize with users. In his judgment, the model with "the best emotional maturity compared to other models" was Claude Sonnet 4.5.